An underscore in a TypeScript method name is correct when you write a driver for Claude's beta browser toolset: the click member stays `left_click`, just as in Python. It is marked `protected override async` and, like the other members of a `BetaAbstractBrowserToolset20260801` subclass, receives a call context plus its own typed input. The context's type is `BetaToolsetCallContext` in both SDKs. In this snippet `backend` is your browser wrapper.

```typescript
protected override async left_click(
  ctx: BetaToolsetCallContext,
  input: BetaBrowserLeftClickInput
): Promise<void> {
  await this.backend.click(input.target, input.tab_id);
}
```